Last quarter, an IT administrator named Ravi set up lists of permitted and blocked websites for the Claude in Chrome extension. Developers are now installing Claude Desktop, which has a browser of its own, and he is preparing to build the same lists a second time.

He can skip that work. The Browser pane in Claude Desktop's Code tab follows the same site allowlist and blocklist controls as the Claude in Chrome extension. If an organization already configured those lists for the extension, the Browser respects them automatically.

Two managed settings go further if Ravi wants them. `browserExternalPageTools` turns off Claude's tools on external pages, and `disableBrowserExternalNavigation` set to `true` blocks all external navigation, including allowlisted sites. Both also restrict the built-in browser in Desktop's Cowork and chat.